Volunteers at a library book sale describe donations in a sentence or two, and Claude turns each one into a record. Old books have no ISBN, and the binding often goes unmentioned. The developer copied field definitions from an OpenAPI file that marks such fields `nullable`, and the Claude API answered with a 400 error.

`nullable` isn't part of JSON Schema, so structured outputs (schema-shaped JSON from Claude) reject it. A plain field takes a type list that includes `null`. A field with `enum`, `const` or `allOf` becomes one branch of an `anyOf`, with `{"type": "null"}` as the other:

```json
{
  "isbn": { "type": ["string", "null"] },
  "binding": {
    "anyOf": [
      { "type": "string", "enum": ["hardcover", "paperback"] },
      { "type": "null" }
    ]
  }
}
```

On Claude 5.5 and earlier models, properties that allow `null` count toward the limit on union types.